**Keeping new sharing-link and list tools off after an update**

An administrator whose local Microsoft 365 connector entry already lists `Files.ReadWrite.All` or `Sites.ReadWrite.All` gets new write tools as devices reach Claude Desktop 19.9903.0. The first scope brings sharing links, and the second brings creating, updating, and deleting SharePoint list items. With `"*"` set to `"allow"` in `toolPolicy`, these run unprompted in the Claude tab. Blocking them by name in the entry's `toolPolicy`, ahead of the update, keeps them off:

```json
{
  "toolPolicy": {
    "sharepoint_create_sharing_link": "blocked",
    "sharepoint_create_list_item": "blocked",
    "sharepoint_update_list_item": "blocked",
    "sharepoint_delete_list_item": "blocked"
  }
}
```